**Omitting `model.effort` when updating `anthropic_beta_bedrock_agent`**

`model.effort`, the attribute that sets how hard Claude works on each inference call, has a specific rule for updates in the Anthropic Terraform provider's `anthropic_beta_bedrock_agent` resource (a Managed Agents agent on Amazon Bedrock). An agent update that omits `effort` and sends the stored model ID keeps the stored effort level. The rule has a condition: the model must still accept that level.